Every Monday, open-source maintainer Sofia copies new issue titles from GitHub into a prompt by hand. She would like her Claude Agent SDK agent to fetch them itself.

The remote GitHub MCP server fits this job. MCP, the Model Context Protocol, connects agents to external tools without custom tool implementations. Sofia creates a GitHub personal access token with read access to the repositories she wants to query and sets it as an environment variable:

```bash
export GITHUB_TOKEN=YOUR_GITHUB_PAT
```

In TypeScript, she adds the server to the options she passes to `query()`:

```typescript
options: {
  mcpServers: {
    github: {
      type: "http",
      url: "https://api.githubcopilot.com/mcp/",
      headers: {
        Authorization: `Bearer ${process.env.GITHUB_TOKEN}`
      }
    }
  },
  allowedTools: ["mcp__github__list_issues"]
}
```

The server uses the `http` transport, and the token travels in the `Authorization: Bearer` header. A `status` of `connected` for `github` in the system init message confirms that the token works.